A developer building on Claude Managed Agents has no way to use an organization's Priority Tier capacity there, while a developer calling the Messages API with a supported model can use it if the organization already holds a commitment. The difference comes from the API support of service tiers: the Messages API supports this legacy feature through its `service_tier` parameter, and Managed Agents does not offer it.